`max_iterations` is an optional field of the `user.define_outcome` event in Claude Managed Agents, the event that has the harness grade an agent's deliverable against a rubric. It caps the iterations of that grade-and-revise loop. The default is 3 and the maximum is 20. This TypeScript call to the beta session events API sets it to 5.

```typescript
await client.beta.sessions.events.send(session.id, {
  events: [
    {
      type: "user.define_outcome",
      description: "Write a competitor-pricing report as report.md",
      rubric: { type: "text", content: "- Every claim cites a source URL" },
      max_iterations: 5, // optional; default 3, max 20
    },
  ],
});
```